Choosing a version string is not enough to let Claude view and edit files through Amazon Bedrock; the value also has to reach the model. The Claude Academy course on Claude with Amazon Bedrock handles this by modifying the chat function that calls Claude in two ways: adding a text editor parameter, and placing that parameter in the model configuration. The value is `text_editor_20250728` for Claude 4 and later or `text_editor_20250124` for earlier models, and this step is part of setting up the Text Editor Tool.